**Diagnosing `url_not_allowed` when it appears on every web call**

`url_not_allowed` with the text `no domain is permitted` points to one cause in a Claude Managed Agents (beta) multiagent session: the `allowed_domains` lists that combine for the agent have no domain in common. The `web_search` or `web_fetch` tool remains available to that agent, each call returns this error, and the tool description informs the model of the situation. Prevent it by keeping the `allowed_domains` of every agent in the `predefined_agents` list of `subagents` inside the `allowed_domains` of the session's agent.